**Seeing who approved or denied a connector request**

If a member of a Claude Enterprise organization approved or denied a request for a directory connector, that decider is described the way the requester is: a `user_actor` object with `email_address`, `name`, `type` and `user_id`. One parser can therefore read both people. The requester sits in `actor`, and the decider sits in `resolved_by`, on each entry from the Claude API's List Connector Request Requesters endpoint. Code should also expect null or an object naming an Admin API key by ID there. The Connectors API is in beta (`anthropic-beta: ce-connectors-2026-09-16`) and unavailable with HIPAA readiness enabled.